More than two decades of customers entrusting their data to the company was the reason Salesforce gave for taking part in work on frontier-model safeguards. The company wanted "to help think this through with Anthropic rather than wait on the sidelines," in the words of Meir Amiel. Amiel, who is Salesforce's President and Chief Trust and Infrastructure Officer, made the remark in an interview that Anthropic published on December 18, 2026.